**Q: How can I tell from the compliance feed whether our Workspace Policy now forces Workspaces to use a customer-managed key?**

Read the `external_key` field of the `org_workspace_policy_updated` activity returned by the Compliance API endpoint `GET /v1/compliance/activities`. It states whether a Workspace that retains inference data must have a customer-managed key after the update, and which keys it may use. Its `type` takes one of three values:

- `optional`: a Workspace does not have to have a customer-managed key.
- `required_any`: a Workspace that retains inference data must have one, and any key is allowed.
- `required_specific`: such a Workspace must use a listed key, or a key bound to its user profile.

The requirement applies to Workspaces that retain inference data. The field can be null, and it appears only when your organization is enabled for it.